A purchasing agent at a small fabrication shop needs a new vendor for an off-the-shelf fastener that arrived out of spec. The shop has no drawing for it, because it has always been ordered from a catalog, and nobody can find the usual list of quality terms that goes out with quote requests.

The `supplier-escape-to-alternate-source` skill in the Claude for Manufacturing plugin degrades in both cases and does not fail. Where no drawing exists, as with a commodity or catalog item, it switches to a specification-based request and does not block. Where the standard quality clause set is not available, it lists the clauses found on the current part record and flags the set as **unverified**. The agent still receives a request for quote, with the status of its clauses marked.